**Q: Designer wants a two-stage reply: a reasoning recap on top, the answer underneath, both streamed. Can Claude feed that layout?**

It can. Anthropic's example "Streaming thinking summaries" follows this pattern: present a summary of Claude's thinking as it arrives, then the answer. Request summaries explicitly, since many models default to `"omitted"` and return thinking blocks without text. On a model with adaptive thinking:

```json
{"thinking": {"type": "adaptive", "display": "summarized"}}
```

Tell the designer about timing. On Claude Opus 5.6 and Claude Sonnet 5.6, each summary arrives after the reasoning ends, and no request setting changes that. Those two models can also return an empty block with `"summarized"`. To fill the wait, stream an estimated token count, or request thinking titles in place of summaries; both are in beta.